**Q: I juggle several matters. Where does the claude-for-legal takedown skill save its drafts, and could it read another matter's files?**

The ip-legal plugin's takedown skill checks `## Matter workspaces` in the practice-level CLAUDE.md. When `Enabled` is `✗`, the in-house default, it skips matter handling. When workspaces are enabled and no matter is active, it asks you to run `/ip-legal:matter-workspace switch <slug>` or say `practice-level`. Outputs go to the active matter's folder:

```
~/.claude/plugins/config/claude-for-legal/ip-legal/matters/<matter-slug>/takedown/<slug>/
```

At practice level they go to `takedown/<slug>/`. As for other matters, the skill's rule is never to read another matter's files unless `Cross-matter context` is `on`.